Amara inherited a deployment pipeline from a colleague who changed teams. Rerunning its setup step, she gets HTTP 409 when it tries to register the company's bucket with Anthropic, and she considers creating a second bucket to get past the error.

She doesn't need one. The step calls Create External Storage in the Claude API (`POST /v1/organizations/external_storage`, a beta endpoint requiring `anthropic-beta: efs-2026-10-01`), which registers a bucket in the organization's own cloud account. The response's `error.details.error_code` is `storage_already_registered`, meaning that the organization already has External Storage for this same bucket and has not deleted it.

To find the existing entry, Amara lists the organization's External Storage and looks for her bucket. She can also change the pipeline so that this 409 code triggers that lookup instead of stopping the run.